**Who controls an official MCP extension**

The power to modify, deprecate or remove any official Model Context Protocol (MCP) extension rests with the core maintainers, who hold final authority. Everyday governance is handed to a set of people whom the core maintainers appoint for each `ext-` repository, such as `ext-apps`. These repository maintainers are listed in that repository's MAINTAINERS.md. The division of responsibility comes from SEP-2133, created 2025-01-21, which does not reflect protocol changes made after it became Final.